**Which internet and cluster DNS probes run at sandbox startup?**

*For self-hosted Claude Managed Agents on Kubernetes: do `closed` and `gateway` modes test the same things for internet and cluster DNS before a sandbox starts?*

The internet test is shared, but the cluster DNS test isn't. In both egress modes, the sandbox tries these internet addresses on TCP ports 53, 80 and 443:

- `1.1.1.1`
- `2606:4700:4700::1111`

Only `closed` mode also tests cluster DNS, meaning the servers listed in the pod's `/etc/resolv.conf`, on TCP port 53. These probes come on top of the cluster's API Service and cloud metadata services, which every mode tests. If any of them connects, the sandbox refuses to start and its `worker` container logs the address it reached.